An exact `subject_prefix` is the preferred form in an Anthropic federation rule for GitHub Actions. In Workload Identity Federation (WIF), the federation rule determines which workflow runs can exchange their GitHub identity token for a Claude API access token, and it should trust only the runs you intend.

```json
"subject_prefix": "repo:your-org/your-repo:ref:refs/heads/main"
```

This value names one repository and pushes to its `main` branch. The looser value `repo:your-org/your-repo:*` is reserved for a rule that must match multiple event types from the same repository. When you use it, pair it with a `claims.ref` constraint.